**I've been reading the Managed Agents version of the merchant agent in anthropics/commerce-agents, and it looks to me like `system.md` and the custom tools in `agent.yaml` aren't independent files but mirror the Python package. Have I got that right, and does anything check for drift?**

You have it right. The system prompt file `system.md` is derived from `merchant_agent.prompt` (specifically `merchant_agent.prompt.build_static_system`, with a header in the file listing what differs). The custom tools in the `agent.yaml` manifest, which are the presentation tools that your portal executes, are derived from `merchant_agent.tools.registry`.

The drift check is `scripts/check.py`. It compares `system.md` and those custom tools with their sources. It does the same for the tool lists printed in `merchant-agent/managed-agents/README.md`, which name the merchant tools and the presentation tools.